The night before a trade magazine closes, its managing editor, Alicia, is holding a feature full of percentages, cited reports and interview quotes. Some of the statements look stronger than their support, and she wants to know which.

Among the 16 skills in the Content Writer Skills - Automations.app plugin for Claude, `content-fact-check` fits this task. The plugin's listing says that it audits claims, citations, calculations, quotations and scope in a draft, and that it flags unsupported assertions.

Two limits are part of its description. The skill does not invent missing evidence, so a claim that lacks support is flagged rather than propped up with something made up. It also does not silently approve publication. Alicia would add the plugin from the Claude marketplace, use the skill on the feature and work through the assertions that it flags.